**I heard message threads never touch disk. Doesn't that make them zero data retention by definition?**

The first part is true, but the conclusion isn't. When you use `thread` on the Claude API's `/v1/messages` endpoint, the thread's contents (the conversation, system prompt and tools) are held in memory, encrypted under a server-managed key, and never written to durable storage. They are deleted no more than 1 hour after the thread's last use.

Even so, Anthropic rates message threads as eligible for neither zero data retention (Legacy ZDR or Enterprise Frontier Safeguards ZDR, in beta) nor HIPAA readiness. Under either ZDR arrangement, the API also blocks some requests that include `thread` with a `400` `thread_unsupported_request` error.